Four access-denied errors can appear in AWS CloudTrail for an AWS KMS key that has been added to Claude, and another four arrive whenever the key is checked again. An AWS administrator who sees them can treat them as expected and has the option to filter them out. Their cause is Claude's check of the key under the customer-managed encryption keys (CMEK) feature.